# Code review: adding message threads to a Claude agent loop

The change under review moves a long-running agent to message threads, the Claude Platform feature that holds a conversation on the server so later turns send only new messages. The author added this field to the first Messages API request body and made no change to headers:

```json
"thread": {"type": "create"}
```

The change description reads: "Threads are standard API now. The server saves history permanently, so the local transcript is removed."

**Comment 1: the header is missing.** Calling `/v1/messages` with `thread` is the right endpoint and parameter, but the request also has to send the beta header `message-threads-2026-08-12`. Please add it to the create request and the continue requests.

**Comment 2: the status is wrong.** Message threads are in beta on all models that support them. A beta header exists to give access to experimental features and new model capabilities before they join the standard API, so the description should say "beta."

**Comment 3: the history is temporary.** The conversation, system prompt, and tools sit in memory, encrypted under a server-managed key, and never reach durable storage. Restore the local transcript. The agent needs it when a continue request returns 404 with `thread_not_found`, since recovery means sending the full conversation in a new create request.

**Comment 4: describe data handling accurately.** Note in the description that requests with `thread` are not eligible for zero data retention (ZDR), and that using threads has no effect on the use of other ZDR eligible features.